**Enterprise Admin API key for Claude Tag in Terraform**

The Enterprise Admin API key is the credential that Anthropic's Terraform provider uses for Claude Tag, Claude's settings in Slack. The provider picks it up from the `ANTHROPIC_API_KEY` environment variable. It must carry `read:claude_tag`, and it also needs `write:claude_tag` to apply changes. The key is one part of the setup. You also need the Claude Tag API prerequisites and an installed provider whose block sets `organization_id` to your Claude Enterprise organization's ID. The Claude Tag API is in beta and limited to Claude Enterprise organizations.